**Researching companies and people from Claude**

Someone who wants to discover, research and enrich companies and people while working in Claude can look in the Claude marketplace on claude.com. One entry there takes those aims as its tagline: "Discover, research, and enrich companies and people." That entry is Harmonic. It can be added to Claude, and its address is claude.com/marketplace/plugins/harmonic.